Canto is a software company that makes digital asset management software, which thousands of organizations use to organize, find, and share their brand content. It was founded in 1990, is backed by JMI Equity, and has about 260 employees. Anthropic profiled the company in a "Voice of the CEO" customer story titled "Canto rebuilds its operating model around agents with Claude," built around an interview with CEO Wain Kellum.